The Billing page of the organization admin portal in Claude for Government shows the billing account that funds the organization, along with any spend caps. Not every organization sees it. The Billing tab appears in the portal's navigation only when it applies to the organization, so it can be absent from an owner's view.